**A complete script for a lunchtime demo**

*I'm showing colleagues how Claude pulls data out of an invoice. Could I get one Python file that covers imports through printed result?*

This uses structured outputs through the Anthropic Python SDK with `claude-opus-5-6`:

```python
import anthropic
from pydantic import BaseModel


class Invoice(BaseModel):
    invoice_number: str
    customer_name: str
    total_amount: float


client = anthropic.Anthropic()
invoice_text = """
Invoice #12345
Customer: Acme Corp
Total: $500.00
"""

response = client.messages.parse(
    model="claude-opus-5-6",
    max_tokens=4096,
    output_format=Invoice,
    messages=[
        {"role": "user", "content": f"Extract invoice data from: {invoice_text}"}
    ],
)

print(response.parsed_output)
```

The `Invoice` class, built on Pydantic's `BaseModel`, describes the fields that the response has to follow. `client.messages.parse()` sends the request with that class as `output_format`, and the invoice travels in the user message. The final line prints the extracted data from `parsed_output`.